**Q: I'm curious what an inventory item holds in the Claude Security plugin's Early Reachability Audit. Also, we pull in some big libraries, so how do those affect the line counts?**

A: Each item records five things: the entry point, the trace, the boundaries it is early against (reachable before authentication, without victim interaction, or before a required protocol transition), the configuration required or none, and the reachable lines of code (LoC). For the line counts, the audit names its counting unit once and counts the project's own code. Large third-party or standard-library closures are named separately, and code that lies outside the target is not counted. The audit is stage 2 of the attack-surface-analysis skill in Anthropic's plugin for Claude Code.